A parking operator needs a pricing engine with peak hours, event surcharges, monthly passes, and grace periods, and every rule is already written down. From past projects, the developer has blocked out four days for the usual cycle of generating code, finding gaps, and prompting again.

A single attempt with Claude Fable 5 is worth trying before that plan is fixed. Early testers of Claude Fable 5 reported single-pass implementations of systems that had previously taken days of iteration. Those reports illustrate one of its improvements over Claude Opus 4.8, first-shot correctness on complex, well-specified problems.

The condition matters: the improvement concerns problems that are well specified, so the developer should give the model the complete rule set up front. The testers' results were reports of their own experience, so the output still needs checking against the rules.